**Q:** Which headline patterns come with Anthropic's marketing plugin?

**A:** The plugin's `content-creation` skill, in the knowledge-work-plugins repository, provides seven templates. Bracketed parts are filled in by the writer:

- "How to [achieve result] [without common obstacle]"
- "[Number] [adjective] ways to [achieve result]"
- "Why [common belief] is wrong (and what to do instead)"
- "The [adjective] guide to [topic]"
- "[Do this], not [that]"
- "What [impressive result] taught us about [topic]"
- "[topic]: what [audience] needs to know in [year]"

Each template comes with an example. The second is illustrated by "7 Proven Ways to Reduce Customer Churn" and the fifth by "Build a Community, Not Just an Audience".